Marta maintains the architecture notes for a game studio. The studio has placed a server of its own between developers and Anthropic's models, and she wants to write one accurate line about which terms cover prompts that pass through it.

The server is Claude apps gateway. Inference data, meaning prompts and completions, travels from the Claude Code CLI to the gateway and then to an upstream, which is a model provider configured for the gateway. On data residency, the rule is this: when the Anthropic API is a configured upstream, the organization's existing data-handling agreement applies to the inference path. Marta therefore checks which upstreams the gateway has configured. If the Anthropic API is among them, her note can point to the agreement the studio already has. The statement is conditional on that upstream, and she should keep the condition in her note.